Mei is tidying the dependency list of an asynchronous web scraper that sends pages to Claude for summarising. The list holds two entries that a former teammate added so the Anthropic Python SDK could use aiohttp:

```text
anthropic[aiohttp]
httpx_aiohttp
```

She is migrating from SDK `0.x` to v1 and is unsure whether both entries are still needed.

Only the first one is. When moving to v1 of the Anthropic Python SDK, drop `httpx_aiohttp` from the requirements, because `anthropic[aiohttp]` is enough. Her list shrinks to this:

```text
anthropic[aiohttp]
```

Version 1 is built on `httpx2`, an API-compatible fork of `httpx` maintained by the Pydantic team. The SDK's own re-export `anthropic.DefaultAioHttpClient` already points at `httpx2` and keeps working unchanged, so any code of hers that uses that class stays as it is.